**CMEK on Claude Platform compared with Claude Enterprise**

CMEK, or customer-managed encryption keys, reaches different amounts of data in the two products. Claude Platform splits the work into stages: you add the key to the organization's **Encryption keys** list, verify it, and afterward attach it to a workspace in a step of its own. Claude Enterprise applies CMEK to the whole organization instead, and it accepts only one key. In both products, applying the key is permanent.